**`builtinBrowserEnabled` and Cowork prompts in Claude Desktop v18.35363.2**

`builtinBrowserEnabled` is the Claude Desktop managed configuration key for the built-in browser. Release v18.35363.2 (2026-12-04) changed its behavior in a Cowork task that a person attends: Claude no longer asked at each step on a private site that the person had added to Allowed sites. Administrators can keep the prompts by setting `mcpPersistentAlwaysAllowEnabled` to `false`. That setting has a side effect, because it also ends saved approvals in Chat and Cowork.